A garden watering app asked Claude about the weather, received a `tool_use` block (Claude's request to run the app's `get_weather` function), and performed the lookup. The developer now has a weather string and needs to hand it back.

In the Claude API, the conversation grows by two messages: the earlier response as an assistant turn, then a user turn holding a `tool_result` block whose `tool_use_id` matches the call. The second request passes the same `tools`. In the Python SDK, with `response`, `messages` and `tools` from the first request:

```python
tool_use = next(block for block in response.content if block.type == "tool_use")
weather = "15 degrees Celsius, partly cloudy"
messages += [
    {"role": "assistant", "content": response.content},
    {
        "role": "user",
        "content": [
            {"type": "tool_result", "tool_use_id": tool_use.id, "content": weather}
        ],
    },
]
followup = client.messages.create(
    model="claude-opus-5-6",
    max_tokens=1024,
    tools=tools,
    messages=messages,
)
final_text = next(block for block in followup.content if block.type == "text")
print(final_text.text)
```

Claude's answer arrives in a `text` block.